**When a Claude Academy enrollment disappears between requests**

A Claude Academy enrollment that appeared in yesterday's response can be absent today, and no notice accompanies the change. This happens, for example, after the member deletes their Claude Academy data or after the member leaves the organization. Code that compares successive responses should expect such gaps from the Claude API's List Academy Enrollments endpoint (`GET /v1/organizations/academy/enrollments`). Only Claude Enterprise organizations without HIPAA readiness enabled can call it, using an Admin API key that carries `read:academy`.